**Decision guide: handling primary sources in `k12-lesson-plan-creation`**

The `k12-lesson-plan-creation` skill in anthropics/k12-teacher-skills loads `references/social_studies.md` for social studies and history. Under that file Claude builds one lesson within a unit arc, follows the C3 inquiry arc, and points to primary sources. Each lesson uses two real sources, cited by title, author, date and archive. These questions settle how each one is treated.

**Is web search available?** If so, Claude is told to confirm a source before using it.

**Is it public-domain text, meaning pre-1929 or a government document?** An excerpt is reproduced as a `source_card`, the block that shows the excerpt with its citation.

**Is it an image, photograph, political cartoon or copyrighted text?** It is not reproduced. The plan names it in Materials and in the phase that uses it.

**Was the URL verified to resolve this session?** Only then does the full URL go in the citation. Otherwise the citation gives the archive and collection by name and nothing more. Call numbers and catalog IDs likewise appear only when verified.

**Should search tips, procurement details or alternate locations be added?** No, because they don't help a teacher mid-prep.

**What explanation is needed?** One sentence says why each source was chosen, and a closing sentence states the tension or contrast the pair creates.

**Can the excerpts serve as the visual scaffold?** Yes. Every lesson needs at least one scaffold on the student page, and `source_card` excerpts qualify, as do a `fill_table` evidence organizer and a timeline. The scaffold is registered in `shared` and pulled with `from_shared`, so the lesson plan shows the same one beside its teacher-facing rationale.